Enabling a workload identity federation rule for the workspace `wrkspc_01AbCdEfGhJkLmNpQrStUvWx` from a shell takes a single curl request to the Claude API:

```bash
curl https://api.anthropic.com/v1/organizations/federation_rules/$FEDERATION_RULE_ID/workspaces \
    -H 'Content-Type: application/json' \
    -H 'anthropic-version: 2026-10-21' \
    -H "Authorization: Bearer $ANTHROPIC_API_KEY" \
    -d '{"workspace_id": "wrkspc_01AbCdEfGhJkLmNpQrStUvWx"}'
```

Set `FEDERATION_RULE_ID` to the rule's ID. Fill the variable in the `Authorization` header with an `org:admin` OAuth access token, such as one from `ant auth login --scope org:admin`, and not with an Admin API key. This request calls the Add Federation Rule Workspace endpoint.